Claude is sometimes told to retry a tool call by itself after the call was refused. In the Claude Agent SDK for TypeScript, version 0.3.349 added this outcome for a non-streamed response (for instance, one that follows a failed stream) containing several tool calls. The call that gets refused is the one deferred by a `PreToolUse` hook.